An advisor taking on a new prospect waits longest when the prospect hands over a large pile of statements, because working through the files sequentially takes more time as the pile grows. Anthropic's prospect-intake skill, part of the Claude for Financial Advisors plugin, names that one-after-another reading as its slowest part. For that reason it has Claude send out a separate `claude-for-financial-advisors:statement-extract` subagent for every file in one message, so that all of them are read concurrently.